Aug 14, 2026 is the end date of the 6-month terms held by Sam Morrow Drums (@SamMorrowDrums, from GitHub) and David Soria Parra (@dsp-ant, from Anthropic). Alongside these two Leads, Tadas Antanavicius, whose handle is @tadasant, takes part as a WG Member. The Model Context Protocol group that these three people make up is the MCP Server Card Working Group.